**Prompt caching with tool use and vision on the Claude API**

Prompt caching, which reuses prompt prefixes marked with `cache_control`, can be used alongside other Claude API features such as tool use and vision. Two kinds of change related to these features break the cache. The first is changing whether the prompt contains images. The second is modifying tool use settings between requests.